A question-and-answer network drew up its moderation budget around Claude Opus 4.8. Now the CTO is considering Claude Opus 5 and asks whether the spreadsheet's rates and totals need rewriting.

In Anthropic's content moderation cost estimate, the two models have identical figures. Each is listed at $5.00/MTok (per million tokens) for input and $25.00/MTok for output. For a platform with 1 billion posts per month at 100 characters each, the arithmetic for either Opus model is:

- Input: 28,600 MTok × $5.00 = $143,000
- Output: 1,500 MTok × $25.00 = $37,500
- Monthly cost: $180,500 USD

Under those assumptions, the budget line stays the same. Actual costs might differ from the estimate. If the total itself is the worry, the same estimate puts the smaller Claude Haiku 5.5 at $3,610 USD per month.